One virtual machine runs everything at a small translation bureau, including the containers that connect Claude to a glossary server. After a suspected intrusion, the developer intends to redeploy in the same folder out of habit.

The folder can't be reused in this case. The bureau's compromised MCP tunnel in Claude Enterprise showed the banner "This is a beta tunnel," and on Docker Compose the replacement for such a tunnel goes in a new directory. The reason is the old `.env` file, which can hold the old token or key.

Leaving the directory behind creates a second job. The old install has a daily renewal that can still run, and the developer removes it during cleanup, before deleting the credentials. The daily renewal stays only when the directory is reused.